**We've run with thinking off for ages and now want to upgrade to Claude Sonnet 5.6. Can we just swap the model name and keep the setting?**

No. Claude Sonnet 5.6 always thinks, meaning that its reasoning can't be turned off, and code that turns off thinking fails on a model that always thinks. A Messages API request that sets `thinking.type` to an off value has to change as part of the migration. Remove the thinking-off setting and start at `low` effort, which is the recommended starting point when moving to Claude Sonnet 5.6 from thinking off. Effort is the control to lower for faster or cheaper responses. Low effort also works both on models that always think and on models that let you turn thinking off.